If a first draft is already good enough, or a deterministic solution is available, Anthropic's "Building Effective AI Agents" guide advises against adding a generate-and-critique loop. Its advice is the same when the criteria for judging output are unclear or subjective, or when the evaluating system lacks the domain expertise to comment meaningfully. Constraints on time and cost that outweigh quality gains, and performance degradation that exceeds the benefits, are further reasons. All six are the guide's conditions for avoiding the evaluator-optimizer workflow.